**Q: `claude-config` holds little more than a YAML file. Does it really need branch protection?**

It does. In Claude Approvals, `claude-config` is the config repository for your organization policy, the `.claude/approvals.yml` file whose rules apply across your GitHub organization in repositories that have the Claude GitHub App installed. The policy is merged into that repository's default branch, and anyone who can push to that branch can change the rules for your other repositories.

Protecting the default branch of `claude-config` is therefore a step in setting up the organization policy. It comes right after you create the repository and install the App, and before you write and merge the rules.